**`claude plugin details` says "not found" for a plugin sitting on my disk**

*The folder is right there. Why can't Claude Code see it?*

Having the folder on disk isn't enough, because `claude plugin details` works only on a loaded plugin. A plugin counts as loaded when it is installed, found in a skills directory, or passed with `--plugin-dir` or `--plugin-url` in the same command. Otherwise Claude Code exits `1` and prints a message like this one for a plugin named `formatter`:

```text
Plugin "formatter" not found. Run `claude plugin list` to see installed plugins, or pass --plugin-dir <path> to load one from disk.
```

To inspect your local folder, load it and ask for the details in one command:

```bash
claude --plugin-dir ./my-plugin plugin details formatter
```